A portfolio manager asks for the short list of numbers from a trial forecast: the overall odds, the odds if nothing goes wrong operationally, and how large the real drug effect probably is.

The Clinical Trial Forecast skill's sim_finalize prompt (anthropics/life-sciences) has Claude gather these in `summary_stats.json`. PTS is the simulation's probability-of-success figure. The file must include at least PTS overall with its 95% Monte Carlo interval, PTS efficacy-only, the probability of operational failure, conditional power at point estimates, and the true placebo-adjusted effect (median and 95% interval) for each primary or co-primary endpoint. It also requires P(true effect > 0), P(true effect < half the phase 2 estimate), P(true effect below the effect the sample size was powered for) if that is known, the observed effect conditional on success, the reference-class base rate, and any second-trial or head-to-head probability the model reports.